**Q: Which controls decide how Claude Tag behaves in a given Slack workspace or channel? I applied a bundle to one channel and it seems to have no effect.**

Each workspace and each channel has two controls on its page under **Claude's access > Channels** in the Claude Tag admin settings. An enable switch turns Claude Tag on or off there. The **Claude Tag version** setting, on the **Advanced** tab, distinguishes **New** (Claude Tag) from **Legacy (disabled)**, the retired earlier Claude in Slack.

Bundles, which are where you add things like a repository for a channel, apply only where the New version answers. Check that your channel is enabled and set to **New**. If it inherits its version, set **New** on the workspace's page.